# What project settings and plugins can do in Claude Code 2.1.285

Claude Code reads configuration from several levels, including project, local, user and managed settings. A project can share settings through its `.claude/settings.json` file, while managed settings come from an administrator. Version 2.1.285 changed what the project level may control.

The sandbox change lists four things that project settings cannot do. They cannot widen or turn off a sandbox that an admin requires. They cannot replace the proxy behind a managed deny list. They cannot extend a strict allowlist, and they cannot reopen managed read-denies.

A second limit applies only on Windows and concerns `env`, the setting that defines environment variables. In project and local settings, `env` stopped setting `ALLUSERSPROFILE`, `SystemDrive` and the `CommonProgramFiles` variables. Anyone who needs those values has to set them in user or managed settings instead.

Shared project settings also figure in a VS Code change. The Manage plugins dialog began asking for confirmation before it removes a marketplace, and before it turns off a plugin that the project's shared `.claude/settings.json` turns on. That dialog gained a plugin options form as well: an install asks for any options still unset, and a gear on the plugin's row changes them afterward. When a plugin action fails, a popup explains the failure and offers the fix where one exists.

Plugins can provide MCP servers, which supply tools to Claude. For stdio MCP servers that come from plugins, 2.1.285 changed `claude mcp get` to hide the command, the arguments and the environment values. The names of the environment variables remain visible in the output.